What should happen when showing someone's video fails? Dmitri, who writes software for a chess club's online tournaments, finds a blank bordered box left behind after a failed attempt, and later attempts for that player do nothing.

The Windows example for the Zoom Video SDK in the Zoom plugin avoids this in `VideoCanvasManager::SubscribeToUser()`. It creates a window and records it in the `m_userWindows` map before calling `subscribeWithView`. The canvas goes into `m_userCanvases` only when that call succeeds. On failure, the method logs the error, destroys the new window and erases the user from `m_userWindows`.

```cpp
if (err == ZoomVideoSDKErrors_Success) {
    m_userCanvases[user] = canvas;
    std::wcout << L"Subscribed to: " << user->getUserName() << std::endl;
} else {
    std::wcout << L"Subscribe failed for: " << user->getUserName()
               << L" error: " << err << std::endl;
    DestroyVideoWindow(hwnd);
    m_userWindows.erase(user);
}
```

Erasing matters because the method skips any user already in `m_userWindows`.